**Decision guide: how to start a Claude Code task and how to let it run**

Two choices come up early in a Claude Code session. One is how Claude should look at the codebase, and the other is how it should proceed once it begins writing code.

**Choice 1: Do you intend to change the code?**

*Yes, a change is coming.* Use Plan Mode. It is the quickest route through Explore and Plan, the first two steps of the Explore, Plan, Code, and Commit workflow. File edits are not possible in this mode. Claude reads files and runs shell commands to learn what it needs in order to work out an approach to the implementation.

*No, you only want to understand the project.* Run the explore subagent. It does not require plan mode, and it fits the case where a general summary of the codebase is the goal and no changes are meant to follow.

**Choice 2: How should Claude carry out an approved plan?**

After you select "approve" on a plan, Claude works through its list items, and the permission mode controls the way it does so.

| What you want | How Claude Code can proceed |
|---|---|
| A say in every step | It asks you at each step |
| File edits applied without a prompt | It auto-accepts file edits |
| A background check screening the work | It runs in auto mode, where a background safety check screens most actions |

The second choice arises only when there is a plan to execute. Someone who ran the explore subagent for a summary alone can stop once the summary arrives.